A museum audio-guide company hasn't yet settled on a cloud provider. Its developer wants the guide scripts written by Claude Fable 5.2 and worries that picking the model will also pick the cloud.

Claude Fable 5.2 is offered in six places:

- the Claude API
- Amazon Bedrock (`bedrock-runtime`)
- Claude Platform on AWS
- Claude Models on Google Cloud (Anthropic managed)
- Claude Models on Google Cloud (Google managed)
- Microsoft Foundry

AWS and Google Cloud each appear twice, and Microsoft Foundry is the remaining cloud option. The model ID is `claude-fable-5-2` everywhere except Amazon Bedrock. If the company chooses Bedrock, the developer sends an inference profile ID, such as `global.anthropic.claude-fable-5-2`, to the `bedrock-runtime` endpoint, which is the only Bedrock endpoint that serves this model.